A plant's IT lead wants the production report to run every night, but she is worried about one thing. If the job starts fresh each time, won't it create a new dashboard every morning and leave managers with a pile of copies?

The `morning-plant-pulse` skill in Anthropic's Claude for Manufacturing plugin handles this by searching before it creates anything. Its instructions have Claude check the `## Dashboards` line on the Open work page first. If that holds nothing, Claude runs an `Artifact` `list` and looks for the exact title *"<Site>: Operations Command Center"*. A new dashboard is created only when both lookups come back empty.

The search is repeated on every run, not just the first. A scheduled run starts with no memory of earlier runs, so looking is the only way it can find the page it built before.